Fullscreen rendering is an alternative rendering path for the Claude Code CLI, meaning a second way for the tool to draw its interface in your terminal besides the classic renderer. It brings three improvements: it eliminates flicker, it keeps memory usage flat in long conversations, and it adds mouse support. The feature is a research preview, so its behavior may change based on feedback. Whether a session opens in fullscreen or in the classic renderer depends on your setup.